**What the `for await` loop iterates over in each Claude Agent SDK version**

Both versions of the Claude Agent SDK TypeScript API read messages with a `for await` loop, and the difference lies in what the loop iterates over. If the message was sent earlier by an awaited call and the loop reads from the session, the pattern is V2 (`unstable_v2_*`): `await session.send()` followed by `for await (msg of session.stream())`. If the prompt is supplied in the loop header itself, the pattern is V1: `for await (msg of query({prompt}))`.